**Q: I'm logging the thinking blocks from my Claude API responses so I can audit the model's reasoning word for word. That text is exactly what Claude thought, right?**

It isn't a word-for-word record. A thinking block is the part of a Claude API response that shows the reasoning Claude did before answering, and the text inside it is a summary. Claude first produces its full thinking, and a different model then writes the summary from it, keeping the key ideas. Your logs therefore show the main line of Claude's reasoning, but the wording comes from the summarizing model. Treat a logged block as a condensed account of how Claude approached the problem, and don't present it as a transcript of the raw thinking.